**Which key permissions do I need to reconcile stored Security posture events with current results?**

*I'm new to the Compliance API and want to set up the daily comparison job. What credential does it run with?*

Use a Compliance Access Key that covers the organization you are checking. The job reads two things, and each has its own scope:

- `read:compliance_org_data` lets it call the Security posture endpoint for current results.
- `read:compliance_activities` lets it read the Activity Feed for attestation activities.

Alternatively, `read:org_audit` serves for both the endpoint and the feed, so a key with that scope can run the whole check. The Compliance API itself has to be enabled first.